**Q: So I pushed my app out with the Vercel plugin in Claude Code and something looks off. How do I see what happened during the deployment without switching tools?**

Run the plugin's log command in Claude Code:

```
/vercel-logs
```

In the Vercel plugin for Claude Code, `/vercel-logs` fetches your deployment logs and analyzes them, so it does more than retrieve the output. You can reach the same capability in plain language by saying "check my deployment logs." For problems you want to watch as they occur, the plugin's listing in the Claude plugin marketplace also describes live log streaming with the `--follow` flag, which is intended for real-time debugging.